**Adding a "show more" prompt to a batch status tool**

A command-line tool prints the Message Batches created with Claude's API, using the Anthropic Python SDK. It has two modes, and each suits a different way of consuming `client.messages.batches.list()`.

The export mode needs every batch. Iterating the return value is enough, because the SDK moves from page to page on its own, a behavior called auto-pagination:

```python
for batch in client.messages.batches.list(limit=20):
    print(batch.id, batch.processing_status)
```

Writing `.list(limit=20).data` in that loop would be a quiet error. The `data` attribute is limited to the current page, so batches on later pages would never be printed. This trap is not special to batches, and it applies to every `list()` call in the SDK.

The interactive mode wants the opposite: one screenful, then a pause. Here the page object is handled directly, and `data` is the right attribute precisely because it stops at the page boundary.

```python
page = client.messages.batches.list(limit=20)
while True:
    for batch in page.data:
        print(batch.id, batch.processing_status)
    if not page.has_next_page() or input("More? ") != "y":
        break
    page = page.get_next_page()
```

`has_next_page()` tells the tool whether to offer the prompt, and `get_next_page()` advances when the user agrees. A page has two more members for manual paging that this tool does not use: the method `next_page_info()` and the attribute `last_id`, which is the cursor.